`grant_type: "authorization_code"` marks the code exchange in Linked billing, a Claude Platform beta. The exchange is an HTTP POST with a JSON body, and no SDK covers `auth.claude.com`. This Python call uses `httpx2`, which comes with the Anthropic SDK. Run it only after checking `state`, then `iss`, then `error`. Here `params` holds the callback's parameters and `assertion_file` is the path to your client assertion.

```python
response = httpx2.post(
    "https://auth.claude.com/v1/oauth/token",
    json={
        "grant_type": "authorization_code",
        "code": params["code"],
        "code_verifier": code_verifier,
        "redirect_uri": "https://app.example.com/claude/billing/callback",
        "client_id": "clid_01ABcDeFgHiJkLmNoPqRsTuV",
        "client_assertion_type": "urn:ietf:params:oauth:client-assertion-type:jwt-bearer",
        "client_assertion": assertion_file.read_text().strip(),
    },
    timeout=10,
)
```